Meera runs IT operations at a logistics company. Teams request Claude for their Slack channels through a ticket form, and after each approval she clicks through admin settings by hand to switch it on. She wants the approval system to do that step itself.

The Claude Tag API fits this job. It lets an organization's own systems set up Slack channels for Claude and change their settings. Through it, software can turn Claude Tag on or off in a channel, set the channel's instructions and model, and check which settings apply. Meera's approval workflow can therefore turn Claude on in each channel that it approves.

Two conditions matter before she plans the work. The Claude Tag API is in beta, and it is available to organizations on a Claude Enterprise plan.